Uncaptured activity and uncaptured transcripts stay missing permanently. That is the warning attached to disabling Anthropic's Compliance API, the API that serves an organization's Activity Feed of activity events along with content such as session transcripts. If an owner disables it for an afternoon, new activity from that afternoon never enters the Activity Feed, and in a Claude Enterprise organization local session transcript content from those hours goes uncaptured too. Re-enabling the Compliance API in the evening brings neither back.